**Can I trim the shell variables off the local worker command?**

*I like minimal commands. For a local worker on self-hosted Claude Managed Agents, are the three prefixed variables optional polish?*

```bash
histchars= HISTFILE=/dev/null INPUTRC="$HOME/.config/cma/worker.inputrc" \
  ant beta:worker poll --workdir "$HOME/cma-workspace"
```

Keep them. They make the shell behind the `bash` tool run each command as the agent wrote it. `histchars=` stops `!` from being read as a history reference. `HISTFILE=/dev/null` means that no history file is read or written. `INPUTRC` points to a file with two lines:

```text
$include /etc/inputrc
set disable-completion on
```

Without it, completion would consume each tab character in a command. Store that file outside the working directory, because the agent's file tools could rewrite it there.